A job board rewrites employers' rough postings into clean listings. January hiring season has tripled submissions, and the developer has added a homemade queue that spaces out calls to Claude so fewer of them get turned away for arriving too fast. Listings now appear hours late.

Those refusals point to rate limits, the caps on how much traffic the service accepts. The job board runs on Claude Models on Google Cloud (Anthropic managed), the Claude API that Anthropic operates and customers reach through a Google Cloud project. For this offering, rate limits are Anthropic Support's responsibility, together with models and API errors, and higher limits can be requested. The rate limits documentation for Claude Models on Google Cloud (Anthropic managed) is the reference for making that request. Anthropic Support is at https://support.claude.com/en/articles/9015913-how-to-get-support. Google Cloud Support handles account, access, and billing matters instead.